A recycling plant's release job for its sorting-guide plugin has been rechecking since breakfast, and every scanned version still reads `scan_unavailable`. The developer wants a cutoff and a rule for what happens when it is reached.

With the Claude Platform Plugins API, the cutoff is his to choose, and 1 hour is an example of such a limit. The action at that point depends on the plugin's history. If no version has ever had a `pass` or `warn` scan, he should get a new scan. For an organization-owned plugin in a `manual` marketplace, uploading the same files as a new version does that.

If some version did earn `pass` or `warn` before, the job should stop without uploading and try again later. Requests that send the `ce-plugins-2026-09-01` beta see hyphens in place of underscores in this `reason` value.